**Q: Hardest Zoom Team Chat samples?**

Three of them carry the three-star Advanced rating in the Team Chat samples reference of the Zoom plugin for Claude, a partner-built plugin in Anthropic's knowledge-work-plugins repository. The first, zoom-erp-chatbot-sample, is listed as best for enterprise integration. The second, task-manager-sample, is a full CRUD application, meaning that it creates, reads, updates and deletes records. The third, zoom-teams-chat-snowflake-sample, shows Snowflake data integration. Advanced is the top of the three ratings used for the 10 official Zoom samples in that reference, above Beginner and Intermediate, and all three Advanced samples are Node.js projects.